"My counterpart at another agency says she types questions straight into the admin portal. I can't find anything like that," wrote Devon, who administers Claude for Government for a transit authority.

What his counterpart uses is Ask Claude, the panel where administrators ask Claude about Claude for Government and their own deployment. The **Ask Claude** button sits at the top of two views in the admin portal: the organization admin view and the tenant view. Devon should open one of those views and look at the top.

If the button isn't there, the next step is to contact his Anthropic representative. The same route covers the opposite wish: an administrator who wants Ask Claude turned off for their agency also contacts their Anthropic representative.